**Describing a game quest with fixed choices and shared parts**

A studio generates side quests for a role-playing game. Difficulty must be one of three words, and the start and end locations share one shape that the developer would like to define once.

Structured outputs in the Claude API hold Claude's response to a JSON schema, and the supported vocabulary covers this design. The basic types are object, array, string, integer, number, boolean and null. The keywords `enum`, `const`, `anyOf`, `allOf` and `$ref`/`$defs` work too. Here `enum` limits difficulty, while `$defs` and `$ref` reuse the location:

```json
{
  "type": "object",
  "properties": {
    "difficulty": {"type": "string", "enum": ["easy", "normal", "hard"]},
    "start": {"$ref": "#/$defs/place"},
    "end": {"$ref": "#/$defs/place"}
  },
  "additionalProperties": false,
  "$defs": {
    "place": {
      "type": "object",
      "properties": {"name": {"type": "string"}},
      "additionalProperties": false
    }
  }
}
```

References have one limit: recursive schemas are not supported.